Missing chat history and missing uploaded skills in the Claude add-in on Windows match a known issue. It appeared for some users after the Microsoft 365 updates of September and October 2026, and Anthropic said it was working on a solution together with Microsoft. The warning applies to Claude for Excel, the add-in that brings Claude into Excel workbooks, and it names Windows as the affected platform.